**Q: New to Claude Code here. When I paste a link, does Claude read the whole page like I would in a browser?**

Usually not. Claude Code looks things up on a web page with its WebFetch tool. The URL can be one you supply or one that Claude found, for example in a WebSearch result. For most pages, Claude doesn't see the full text. It asks a question about the page, and a separate model call reads the page and sends back an answer.

As a result, the reply can omit anything Claude didn't ask about. In the terminal, press `Ctrl+O` to see the question and the answer. If something is missing, ask Claude to fetch the page again and say what to look for, or ask it to run `curl` on the URL through the Bash tool to get the raw page.